CI failures and review comments on a pull request can be handed off from your phone: tell Claude to watch the pull request and fix them as they come in. The place to give that instruction is a Claude Code cloud session opened in the Claude mobile app for iOS or Android. An open cloud session is also where you see how far the task has come, reply to Claude's questions, and change course.